**Q: If I push Claude to fire tools simultaneously, what stops it from inventing an argument that should come from an earlier call's result?**

The prompt should cover that case. Claude's latest models already have a high success rate at parallel tool calling without prompting, and a `<use_parallel_tool_calls>` block asking for all independent calls at once can raise it to about 100 percent. Anthropic's sample block ends with the safeguard you want:

```text
However, if some tool calls depend on previous calls to inform
dependent values like the parameters, do NOT call these tools in parallel and instead
call them sequentially. Never use placeholders or guess missing parameters in tool
calls.
```

Three unrelated file reads go out together, while dependent calls stay sequential.